A travel-planning assistant learns mid-conversation that the customer wants only train routes, and the app records that as an inserted instruction, along with a chosen effort level. The developer needs both to survive when the chat gets condensed.

On-demand compaction, a Claude API beta requiring the `compact-2026-09-04` header, replaces summarized messages with a single `compaction` block. Instructions and per-message effort levels set by `role: "system"` messages in that range stop applying, so they must be stated again.

Position matters. The `messages` list opens with the compaction block, then the customer's next new `user` turn, and directly after that turn comes a `role: "system"` message repeating the trains-only rule and the effort level. The app then leaves that message in its history for subsequent requests. This ordering covers the basic case where no earlier turns are kept after the block.